**Q: Default options in the decision tree at the end of subpoena-triage (litigation-legal plugin, claude-for-legal repo)? Fixed or adjustable?**

Adjustable. The subpoena-triage skill ends with a next-steps decision tree, a list of possible paths from which the lawyer chooses, and it has five default branches:

1. Draft the X
2. Escalate
3. Get more facts
4. Watch and wait
5. Something else

In the skill file's words, these five "are a starting point, not a lock-in." Claude is told to customize the options to what the triage of that subpoena produced, so the tree at the end of a given run can differ from the default list.